**The instructions everyone pastes from a shared note**

At a small consultancy, staff ask a Claude-based tool to tidy up client reports. One analyst wrote a very good set of formatting instructions, and colleagues now copy it from a shared note, often an old version. Others improvise their own wording each time.

Prompts in the Model Context Protocol (MCP) are made for this. MCP is a protocol for connecting Claude to external services and data sources, and prompts are one of its three core primitives, alongside tools and resources. A prompt provides pre-crafted, high-quality instructions for a common workflow, such as document formatting.

The firm's developer builds the analyst's instructions into a prompt on an MCP server using the MCP Python SDK, and the tool's MCP client consumes it. Prompts are user-controlled, so each staff member remains the one who chooses to use the formatting workflow.